**Controlling credentials, TLS, region and pooling for a session store**

Credentials, TLS, region, and pooling stay in the developer's hands when Claude Agent SDK session transcripts are mirrored through one of the SDK's example adapters. The reason is that the backend client is configured first, for example `new S3Client({ region: "us-east-1" })` from `@aws-sdk/client-s3` in TypeScript, and then supplied to the adapter as a ready instance. All of the reference `SessionStore` adapters work this way: S3 for object stores, Redis for key-value stores, and Postgres for relational databases or document stores.